**Who controls the lifetime of remote session transcripts?**

*Local sessions default to 6 years in the Claude Compliance API, so I figured cloud sessions match. Right?*

They differ. Remote session transcripts, which record sessions in the cloud, have no default retention period. For those other than Claude Tag, your users control them by default, and your organization's retention policy also applies to sessions that Claude starts from a chat. Claude Tag transcripts follow a separate rule tied to their channel or Slack workspace.

The Compliance API cannot return content that has been deleted. If you must keep chat content or remote transcripts after deletion, under a legal hold for example, export chat, file, artifact, and remote session content to your own archive as you ingest it.